**Q: Where does Anthropic's bar prep skill send students to confirm what their state's exam covers?**

The `bar-prep-questions` skill in the law-student plugin of the claude-for-legal repository treats the NCBE, which developed the NextGen Bar Exam, as the authoritative source. It names these pages:

- Exam format by jurisdiction, including whether a state has moved to NextGen: https://www.ncbex.org/ under "Exams", then jurisdiction information.
- The NextGen subject outline: https://www.ncbex.org/exams/nextgen
- Subjects for the traditional Uniform Bar Exam (UBE), covering its MBE and MEE components: https://www.ncbex.org/exams/mbe and https://www.ncbex.org/exams/mee

Claude is told to point the student there before generating any questions.